**The renewal-tracker command and its limit**

`/commercial-legal:renewal-tracker`, a command of the Commercial Counsel plugin in Anthropic's claude-for-legal repository, outputs everything with a cancel-by deadline in the next 90 days, grouped by urgency.

```
/commercial-legal:renewal-tracker
```

Its coverage is limited. Renewal tracking only knows about contracts that were reviewed through the plugin or bulk-loaded from the contract lifecycle management (CLM) system. Any contract signed before the plugin was installed needs a one-time scan.